Signals, scores, CRM data, RoomieAI and community activity are all available on accounts that already exist in a Common Room workspace, which have the object type `Organization`. Net-new companies come with a shorter list, according to the Prospector usage guide of the partner-built Common Room plugin in anthropics/knowledge-work-plugins: name, domain, size, industry, capital raised, revenue and location. Those are the fields of the object type called `ProspectorCompany`.